# Interview Questions: Approvals for Custom Tools in Claude Managed Agents (Python)

These questions test whether a candidate understands custom tools, which the developer's client runs after a Claude Managed Agents session emits `agent.custom_tool_use`. Permission policies on such tools require `anthropic` 2.19.0 or later.

**1. Sketch the branching.**
Expect two levels of `match`. The outer one is `match event.type:` with `case "agent.custom_tool_use":`. The inner one is `match event.evaluated_permission:` with `case "allow":` and `case "ask":`.

**2. Is a deny branch missing?**
No. The server answers a denied call, so the client has nothing to send.

**3. Write the body of the `"ask"` case.**

```python
approved = approved_by_user(event.name, event.input)
client.beta.sessions.events.send(session.id, events=[{
    "type": "user.tool_confirmation",
    "tool_use_id": event.id,
    "result": "allow" if approved else "deny",
}])
if approved:
    client.beta.sessions.events.send(session.id, events=[{
        "type": "user.custom_tool_result",
        "custom_tool_use_id": event.id,
        "content": [{"type": "text", "text": call_tool(event.name, event.input)}],
    }])
```

A good answer notes that `approved_by_user` and `call_tool` are written by the developer and are not SDK functions.

**4. Why is the second send needed after an approval?**
A confirmation only grants permission. The client still owes the execution and the result. A careful candidate also points out that `event.id` moves from `tool_use_id` in the confirmation to `custom_tool_use_id` in the result.

**5. Four calls arrive: one allowed, one asked and approved, one asked and rejected, one denied. How many events answer them?**
Four. The allowed call takes a result. The approved call takes a confirmation followed by a result. The rejected call takes a confirmation with `"deny"`. The denied call takes nothing.

**Bonus.** What does this code miss? If an interrupt closes the call while someone is approving it, the tool runs anyway.